Something to clean and something to learn from: a memory-curation job in Claude Managed Agents needs both. The thing to clean is a store that already exists, and Claude checks it, removes duplicates and restructures it. The learning material is past session transcripts, at least 1 and at most 100, searched for insights to fold into the result. When creating a dream (research preview, Claude API), these are the `memory_store` input with `memory_store_id` and the `sessions` input with `session_ids`.

```python
# Python SDK
{"type": "memory_store", "memory_store_id": store_id}
{"type": "sessions", "session_ids": [session_a, session_b]}
```